The `/infringement-triage` skill, part of the ip-legal (IP Counsel) plugin in Anthropic's claude-for-legal repository, tells Claude where to save its triage memo, a flag list of infringement factors. With matter workspaces enabled and a matter active, the memo goes inside that matter's folder:

```
~/.claude/plugins/config/claude-for-legal/ip-legal/matters/<matter-slug>/outputs/infringe-<mode>-<subject-slug>-YYYY-MM-DD.md
```

In any other case, Claude writes to the practice-level outputs folder and surfaces the path to the user:

```
~/.claude/plugins/config/claude-for-legal/ip-legal/outputs/infringe-<mode>-<subject-slug>-YYYY-MM-DD.md
```